Priya has a small Node.js server on her laptop that lets Claude search her team's internal wiki. She wants colleagues to add it to Claude Desktop with one click, but a zip of her code alone tells the app nothing about what the program is or how to start it.

The format she needs is an MCP Bundle (`.mcpb`), a zip archive holding a local MCP server together with a `manifest.json` file. That manifest is required. It is the metadata that describes what the bundle does, how to run it, which tools it provides, and what configuration it needs. Priya generates it with the MCPB CLI and then packs it with her server:

```bash
npm install -g @anthropic-ai/mcpb
mcpb init
mcpb pack
```

`mcpb init` creates the manifest, and `mcpb pack` produces the `.mcpb` file that Claude Desktop installs.